A wedding planner keeps forgetting to start the AI recap on client calls, so she asks her freelance developer, Bao, to make the Windows app begin it whenever it can and tell her when it cannot.

Bao follows the Smart Summary (AI meeting summary) example for the Zoom Meeting SDK for Windows in the partner-built Zoom plugin, from Anthropic's knowledge-work-plugins repository. Enabling and starting are separate states with separate callbacks. Each acts only when the handler is non-null and `IsForRequest()` is false.

```cpp
void onSmartSummaryStateSupportedButDisabled(
    IMeetingEnableSmartSummaryHandler* handler) override {
    if (handler && !handler->IsForRequest()) {
        handler->EnableSmartSummary();
    }
}

void onSmartSummaryStateEnabledButNotStarted(
    IMeetingStartSmartSummaryHandler* handler) override {
    if (handler && !handler->IsForRequest()) {
        handler->StartSmartSummary();
    }
}
```

For the messages she asked for, `onSmartSummaryStateNotSupported()` reports an unsupported meeting and `onFailedToStartSmartSummary(bool bTimeout)` reports a failed start.